Priya's overnight cleanup job unlinks Claude Tag Bundles from archived Slack channels. One night the network dropped after a request went out, the job retried, and the retry failed with "not found." She suspected a bad identifier and spent the morning checking them.

The behavior comes from Detach Bundle, the beta Claude API organization endpoint `DELETE /v1/organizations/claude_tag/bundles/{bundle_id}/targets/{target_id}`. A repeated detach returns HTTP 404. When the first request has already detached the Bundle from the channel or workspace, sending the same request again gets a 404, not a second 200 confirmation.

Priya can adjust her retry logic so that a 404 on a repeat of the same `btgt_` Bundle Target is logged as the expected result of detaching twice, while the first successful call is recognized by its HTTP 200 response with `type` set to `"bundle_target_deleted"`.